**Q: Am I right that having a glossary is enough for Brand Voice to rate Terminology High?**

That's right, provided the terms are explicitly listed in it. Under the confidence scoring used by Tribe AI's Brand Voice plugin for Claude Cowork, the Terminology section of generated brand guidelines is High when its terms are explicitly listed in a style guide or glossary. Terms that are used consistently in templates and calls, so that the rating rests on a pattern rather than a list, score Medium. The Low rating covers terms seen in just one document or inferred from the brand's personality.